The `anthropic` package, which is the Python SDK for the Claude API, keeps its methods structured in 1.x as they were in the last 0.x release. The step between the two was kept small on purpose: no method was restructured, and upgrading does not require adopting a new coding pattern. The changes lie elsewhere. Long-deprecated surface was removed, the HTTP layer switched from `httpx` to `httpx2`, and Python 3.10 became the oldest supported interpreter.